**Retired EFS bucket: safe to just revoke Anthropic's access?**

*We've stopped using a bucket, and everything in it is past the retention period. I was going to strip Anthropic's permissions and call it done.*

Hold off on that. After you stop using a customer-owned bucket with Enterprise Frontier Safeguards (EFS, in beta), delete the bucket's storage destination if you can. If you're unable to delete it, talk to your Anthropic account team before you remove Anthropic's access to the bucket. The age of the data doesn't create an exception: this guidance applies even once every object in the bucket is past the retention period, which is your situation. Try the deletion, and if it isn't possible, leave the permissions in place until you've spoken with the account team.